**I thought all the special error codes on the default Claude Code managed settings update were 400s, so my handler only inspects those. Am I missing anything?**

You are missing one. `POST /v1/organizations/claude_code/managed_settings/rbac_group_default` can also answer with HTTP 403 and the code `sandbox_egress_restricted`. It is the only endpoint-specific code listed under 403, while the other five use 400.

Extend your handler so that it reads `error.details.error_code` from the response body on a 403 as well, since that field holds the code. General Claude API HTTP errors remain possible on top of these. The endpoint belongs to the Claude Code Managed Settings API, which is in beta and available only to Claude Enterprise organizations.